**Q: Changed the model ID to `claude-sonnet-5-6` on my laptop and it worked. Will it behave the same once it's deployed behind our proxy?**

Check before you assume so. The first migration step for Messages API code has two parts: update the model ID, then confirm that your platform, deployment, region, SDK, and any gateway support Claude Sonnet 5.6. If production uses a different region, SDK version, or gateway than your laptop, verify each of those.

A second step concerns waiting time. Show progress and avoid timeouts if any of these describes your app: it uses LiteLLM, it streams thinking summaries, or it has a client that waits for text. Both steps apply regardless of which Sonnet or Haiku model you are leaving.